Two shift supervisors share a warehouse office PC. At the end of his shift, Omar signs out of Claude in Excel as a courtesy. The next morning, Lena finds that her Outlook chats with Claude have vanished.

Claude for M365 behaved as designed. When a user signs out in Outlook, or in an Office app that shares Outlook's storage, the add-in deletes Claude for Outlook data immediately after the user confirms. On this PC, Excel shared that storage, so Omar's sign-out counted even though he was not in Outlook.

The deletion covers every user's Claude for Outlook data in that storage, not only the data of the person signing out. Lena's conversations cannot be recovered, because no server keeps a copy. Conversations in Excel, PowerPoint, and Word are kept, as are memory notes.